# Decision guide: which part of "Claude on Google Cloud" matches your need?

The Claude Academy course "Claude on Google Cloud" is divided into eight sections: Accessing Claude with the API, Prompt evaluation, Prompt engineering techniques, Tool use with Claude, Retrieval Augmented Generation, Features of Claude, Model Context Protocol, and Agents and workflows. This guide matches several common goals to the right material.

**You want Claude to interact with external functions and APIs.** Go to "Tool use with Claude." There you extend Claude with custom tools and functions, and you build apps with function calling, multi-turn tool interactions, batch tool calling and built-in utilities.

**You are building a production retrieval system.** Choose "Retrieval Augmented Generation," an implementation guide for production RAG systems. Its topics are text chunking, embeddings, hybrid search with BM25, multi-index architectures, reranking and contextual retrieval.

**Your question is how to structure an autonomous AI system.** "Agents and workflows" is the match. It treats architecture patterns, namely parallel execution, operation chaining and conditional routing, together with effective debugging strategies.

**Your app needs vision, PDFs, citations or caching.** The course covers these as advanced Claude features: vision capabilities, PDF processing, citation generation and prompt caching.

**You have not yet made a basic request.** Begin with "Accessing Claude with the API," the starting point for fundamentals. API authentication, basic requests, conversation management, system prompts and structured output generation are all taught there.